The `commerce-trust-safety` skill in the commerce-builder plugin (anthropics/commerce-agents) assigns two checks to the backend, made against its own store. One is whether the principal, the authenticated party bound to the session, owns a record such as an order, ticket or listing. The other is whether the step that a call depends on has happened. Provenance, an id's presence in the session's records, does not make the record the principal's and does not make it ready.